An `allowed_hosts` entry on a Claude Tag Bundle credential names either one host or a wildcard. The entry `api.example.com` matches that host only. The entry `*.example.com` matches every host under `example.com`, at any depth, but it does not match `example.com` itself. The list determines which hosts get the credential when Claude sends a request. The field belongs to the Claude Tag API, a beta available to Claude Enterprise organizations only.